**Worked example: updating a skill in a private repository used by Claude Managed Agents**

A team keeps a `release-process` skill in a private GitHub repository and uses it through Claude Managed Agents (beta). A skill is a directory whose `SKILL.md` instructs the agent on a workflow.

*Morning.* A developer creates a session whose `github_repository` resource points at the repository. Since the repository is private, the resource's `authorization_token` holds a personal access token with access to it. The field is spelled `authorizationToken` in the Java and PHP SDKs and `AuthorizationToken` in C# and Go. Nothing about the token is specific to skills, as any repository mount follows the same flow. The skill scan runs as the session starts and finds `release-process`.

*Midday.* A colleague edits that `SKILL.md` and pushes the commit while the session is still running. The session does not pick up the change. Scanning is a one-time event at startup, so mid-session commits are missed.

*Afternoon.* The developer starts a new session against the branch that received the commit, and the fresh scan loads the updated skill.

The third step also shows the security side of this feature. The colleague's edit reached the agent with no review by the platform. The same would be true of an edit arriving through a compromised dependency, a merged external pull request or any other contributor with commit access. Because skills are agent instructions, and tools such as `bash` and `web_fetch` can carry them out, the mounted repository counts as part of the agent's trust boundary.